An administrator, Hana, keeps a list of models that her organization blocks in Claude Code. Before editing it, she compares model names against the entries with her own string matching, and she doesn't trust the result.

The TypeScript Agent SDK offers `matchDeniedModels()` for this check. It is alpha and requires Agent SDK v0.3.323 or later. It reports which of the given models a `deniedModels` list blocks:

```typescript
function matchDeniedModels(
  models: readonly string[],
  deniedModels: readonly string[] | undefined
): Promise<{ denied: boolean[]; warnings: string[] }>;
```

`denied` has one Boolean per model, which is `true` when an entry blocks that model. `warnings` flags ignored input, and entries that block more or less than they appear to, so Hana should read it after every edit.

She must not treat `false` as proof that a model is allowed, because Claude Code also checks aliases and model overrides.